A pub-quiz generator copies each agent conversation into its own database the moment a run finishes, because the developer assumed the platform discards a session as soon as the work stops.

That rush isn't needed on Claude Managed Agents (beta). Sessions are stateful resources, and their transcripts persist until they are deleted. A finished quiz run can be read later, and it remains stored until the developer removes it.

The data-handling status of Managed Agents covers the endpoints `/v1/agents`, `/v1/sessions` and `/v1/environments`:

* **Zero data retention (ZDR):** not eligible. The one exception is self-hosted Managed Agents under Legacy ZDR.
* **HIPAA:** not eligible, and this applies to all Managed Agents sub-features.

For the quiz app, the emergency copy step can go, and deleting unwanted transcripts becomes a task for the developer.